**Q: I heard one of the Code with Claude talks is about a guy from a cigar company who isn't even an engineer. Is that right?**

Yes. The Code with Claude session "13 years to 24 hours: How I used Claude to solve a problem I had no business solving" is about someone hired into marketing at a wholesale cigar company. According to the session's description, he used Claude Code to out-ship his dev agency, and in doing so he became "the most effective engineer his company never hired." Beyond that story, the session presents a framework in four parts, which the description says anyone can borrow.